# Worked example: how Claude for M365 records a fetched web address

Every Claude for M365 add-in (Excel, PowerPoint, Word, Outlook) reports web activity to a custom OpenTelemetry collector as tool inputs. When the call has a tool span, the input includes the words of a web search or the full address of a page that Claude fetches. Web fetch runs only with a Claude account sign-in. Web search runs with a Claude account sign-in and also on certain third-party platform connections.

Suppose a user signed in with a Claude account has Claude fetch this address:

```
https://ana:pass123@files.example.com/q3.pdf?SIG=abc123&token=xyz789#summary
```

The collector receives:

```
https://files.example.com/q3.pdf?SIG=REDACTED&token=xyz789
```

Each change follows a rule:

1. The user name and password (`ana:pass123`) are left out.
2. The part after `#` is left out.
3. The query string is kept.
4. The value of `SIG` becomes `REDACTED`, because `sig` is on the redaction list and matching accepts any mix of upper and lower case.
5. The value of `token` stays as written, because that parameter is not on the list.

The complete list is `AWSAccessKeyId`, `Signature`, `sig`, `X-Goog-Signature`, `X-Amz-Signature`, `X-Amz-Credential`, and `X-Amz-Security-Token`. The first four come from OpenTelemetry's URL convention. All other parameters are recorded unchanged, including other tokens and keys.

Two further cases apply. An address carried as the value of a parameter, as in a link that a mail filter has rewritten, gets the same treatment, one level deep. Text that is not an `http` or `https` address is not recorded.